**Stop signs: four moments to halt an EFS rollout for a customer**

Platforms on Claude that set up Enterprise Frontier Safeguards (EFS) with a customer-held bucket meet a few situations in which continuing is the mistake. A linked workspace, in what follows, is a workspace tied to a single customer's user profile.

**Stop if the linked workspace is on Legacy zero data retention (Legacy ZDR).** EFS cannot be switched on there. Create a new linked workspace for the customer, then shift their traffic to it.

**Stop if attaching the bucket returns `baa_confirmation_required`.** This response to the Admin API attach request redirects you to a different route: open the Claude Console and create a new linked workspace there.

**Stop before sending a request if the customer uses a key that is not attached yet.** No request may pass through the workspace in that state, and test requests get no exception. You can attach the key together with the bucket in one request or in a later request; traffic waits in both cases until the key is on.

**Stop if someone is about to deploy the Amazon S3 files printed in Anthropic's documentation.** The seven-role CloudFormation template and the Terraform file shown there are meant for reviewing each role's full policy. Their headers describe deployment, yet they must not be deployed, and no trust policy should be lifted from them. The text `o-xxxxxxxxxx` marks a reading copy: it replaces Anthropic's AWS organization ID, and a setup built from such a copy fails **Test setup**.

The first two signs both lead to a new linked workspace. The third calls for attaching the key, and the fourth for setting the reading copy aside.